A finance analyst at a furniture company, Tomás, is asked to review marketing results each month. Raw figures alone do not help him much, because he also needs to know what those figures mean inside his company. He wonders whether one connection could give Claude the numbers along with their meaning.

The Funnel plugin in the Claude marketplace is presented as doing that. According to its listing, Funnel "brings all your marketing data, semantics, and business context to Claude in one trusted integration". Three things are named there: the data itself, its semantics (what the data means) and the business context around it. The word "trusted" is the listing's own description. The listing adds that this single integration covers Google Ads, HubSpot and hundreds of other platforms, so users can ask questions and get answers where they do their work.